# How to put a gateway in front of Amazon Bedrock for Claude Code

These steps are for operators whose LLM gateway exposes the Amazon Bedrock InvokeModel format to Claude Code clients.

**1. Point the client at the gateway.** Both variables are needed to select this format:

```bash
export CLAUDE_CODE_USE_BEDROCK=1
export ANTHROPIC_BEDROCK_BASE_URL=https://gateway.example.com
```

**2. Route the inference endpoints.** Claude Code calls `/model/{model}/invoke` and `/model/{model}/invoke-with-response-stream`. A third endpoint, `/model/{model}/count-tokens`, is optional.

**3. Leave two body fields alone.** The request fields `anthropic_beta` and `anthropic_version` must reach the upstream exactly as Claude Code sent them.

**4. Expect inference-profile traffic.** Your gateway will see `GET /inference-profiles?type=SYSTEM_DEFINED`. If the configured model is itself an inference profile, it will also see lookups at `GET /inference-profiles/{profile}`.

**5. Relay the stream in its native form.** Bedrock answers the streaming endpoint with a binary `application/vnd.amazon.eventstream` body, and that is what Claude Code parses. Don't turn it into server-sent events, and don't change its `Content-Type`, because either edit leaves Claude Code unable to read it.

**6. Don't tidy up guardrail events.** If a Bedrock guardrail blocks a reply, Bedrock can send events that point to a content block whose `content_block_stop` has already gone by. Claude Code depends on getting those events exactly as Bedrock sent them.

A different case arises if your gateway translates from Bedrock's binary event stream. That upstream has no `ping` events, and Claude Code aborts any stream that stays silent beyond its streaming idle timeout. During a long thinking pause the translated stream can fall silent unless the gateway generates its own `ping` events.